**The two prompts for working an issue in Claude Code**

"what's the top-priority issue assigned to me?" and "go ahead and fix it" are two prompts that take Claude Code through an issue from start to finish, provided the issue tracker is connected via MCP (a one-time `.mcp.json` configuration).

```
> what's the top-priority issue assigned to me?
> go ahead and fix it
```

In response, Claude Code queries the tracker, reads the ticket, locates the relevant code, proposes a fix and runs the tests. You finish the session with a reviewable diff and the context needed to close the ticket.